No build command comes before an approved brief in the Code Modernization plugin's sequence. Ahead of the brief sit preflight, assess, map, extract-rules and, if any rules are flagged for a person, review. Once the brief is approved, its Phase 1 command runs, which is one of `transform`, `uplift` or `reimagine`. Whatever was built then goes through `verify`, and `harden` closes the sequence. This is the order `modernize-status` relies on when naming the next command.